In the gap-surfacer skill of Anthropic's claude-for-legal regulatory-legal plugin, which tracks gaps between regulations and company policies, notifications to gap owners are switched on by default. Each tracked gap has an `owner_slack` field meant for the owner's Slack user ID or handle. Leaving that field empty is how an owner is opted out of notifications for the gap. Messages that do go out still require the user's explicit confirmation first.